Five hundred characters of an email's body, taken with `email.body.substring(0, 500)`, plus its subject, form the input for judging urgency in an example from Anthropic's Email Agent Demo. The schema lists `required: ["isUrgent", "reason"]`, so the answer carries a boolean verdict and a string explanation. The call to `context.callAgent()` sets `model: "haiku"`, a choice labeled fast and cost-effective by the listener-creator skill, where this example appears.